**Several teams edit our scheduled agents. Can I get notified when somebody changes or removes one?**

Yes, webhooks carry this. Claude Managed Agents (beta) delivers every lifecycle change of a scheduled deployment, the object that runs an agent on a cron schedule, as a `deployment.*` webhook event. Six changes are covered: created, updated, paused, unpaused, archived and deleted. A handler for these events lets your application react without polling.

Keep them distinct from the `deployment_run.*` family, which describes individual firings instead of the deployment itself. Those report whether a scheduled run started, succeeded or failed, and manual runs don't emit them. For tracking who-changed-something moments, `deployment.*` is the family to handle.